`mid-conversation-tool-changes-2026-07-01` and `inline-tools-2026-09-15` are the two beta values for mid-conversation tool changes, which alter Claude's tools after a conversation has begun. The first covers changes by reference. The second covers changes by value or by reference, on the Claude API, Claude Platform on AWS, Claude Models on Google Cloud (Anthropic managed) and Microsoft Foundry. The feature is beta on the Claude API, Claude Platform on AWS, Amazon Bedrock, Vertex AI and Foundry, though Anthropic's docs rule out Bedrock's InvokeModel API. Model support matches mid-conversation system messages, so Claude Sonnet 5 lacks it.